**Q: I'm not very technical. If the clinic plugin's output doesn't match how I like things done, can I just tell it so?**

You can. In Anthropic's claude-for-legal legal-clinic plugin, the cold-start-interview skill has Claude close by explaining that the practice profile, your clinic's saved configuration, gets better with use. An output that feels off usually signals a position to tune, and the note says the output will tell you which one. You can say "update my playbook to prefer X" or "change my escalation threshold to Y," and the relevant skill writes the change. The note ends: "Ten minutes of setup gets you a working profile. A month of use gets you one that reads like you wrote it yourself."